**Reading a command file: `lbo.md`, annotated**

Anthropic's GitHub repository anthropics/financial-services defines the `/lbo` slash command of its financial-analysis vertical plugin in one small Markdown file, `plugins/vertical-plugins/financial-analysis/commands/lbo.md`. The whole file reads:

```markdown
---
description: Build an LBO model for a PE acquisition
argument-hint: "[company name or deal details]"
---

Load the `lbo-model` skill and build a leveraged buyout model for the specified company or deal.

If a company name is provided as an argument, use it. Otherwise ask the user for the target company and deal parameters.
```

Two fields sit in the front matter between the `---` lines. The `description` field states the purpose, "Build an LBO model for a PE acquisition", in which LBO means leveraged buyout and PE means private equity. The `argument-hint` field shows what a user may type after the command: "[company name or deal details]".

Below the front matter come the instructions to Claude. The first sentence names the `lbo-model` skill and the job. The last paragraph handles input with a simple branch. Suppose an analyst types `/lbo` followed by the name of a target company: Claude is told to use that name. Suppose instead the analyst types `/lbo` with nothing after it: Claude is told to ask for the target company and the deal parameters.

Under the repository's README, outputs such as models are drafts for a qualified professional to review and are staged for human sign-off.